During code review, a tech lead at a property agency sees that the virtual viewing page tries to enter the call first and wires up its callbacks afterwards. She suspects that the sequence is wrong and wants a reference for the right one.

The Zoom plugin for Claude gives the lifecycle order for Zoom's Meeting SDK on the Web in its Meeting SDK Web 5-Minute Preflight Runbook:

1. Initialize the SDK and register event handlers.
2. Authenticate the SDK session/token.
3. Join or start the meeting or webinar with role-appropriate credentials.
4. Handle in-meeting events and network/media state updates.

Measured against this order, the code under review is out of sequence: handler registration belongs in the first stage, alongside initialization, and authentication comes before any join or start. The lead asks for those calls to be moved accordingly.